**NVIDIA Skills (Claude marketplace plugin)**

NVIDIA Skills is a plugin listed in the Claude marketplace at claude.com/marketplace/plugins/nvidia-skills. The listing credits NVIDIA as its maker and describes the contents as "NVIDIA agent skills for accelerated-computing workflows." The first of those workflows that the plugin addresses is vehicle-routing optimization with cuOpt, reached through the cuOpt Python API.